# Troubleshooting: Get Session Resource on Google Cloud (Anthropic managed)

**Situation:** A curl call to Get Session Resource, the beta Claude API endpoint for reading one resource of a Managed Agents session, does not return the expected resource on Google Cloud (Anthropic managed).

**Reference request:**

```bash
curl https://claude.googleapis.com/v1/projects/$ANTHROPIC_GOOGLE_CLOUD_PROJECT/locations/global/workspaces/$ANTHROPIC_GOOGLE_CLOUD_WORKSPACE_ID/invoke/v1/sessions/$SESSION_ID/resources/$RESOURCE_ID \
    -H 'anthropic-version: 2026-10-21' \
    -H 'anthropic-beta: managed-agents-2026-04-01' \
    -H "Authorization: Bearer $(gcloud auth application-default print-access-token)"
```

Compare your command with it, one part at a time.

1. **Host and prefix.** The host is `claude.googleapis.com`. The project and the workspace ID belong in the URL path, ahead of an `invoke` segment. If either shell variable is empty, the path is incomplete.
2. **Two `v1` segments.** One comes before `projects` and another comes after `invoke`. Both appear in the correct URL.
3. **Location.** The reference request uses `locations/global`.
4. **Path parameters.** The endpoint takes two strings: `session_id` for the session, placed after `sessions/`, and `resource_id` for the resource, placed after `resources/`. Confirm that they are not swapped.
5. **Token.** The bearer token is the output of `gcloud auth application-default print-access-token`. A command copied from a direct `api.anthropic.com` call may still carry `$ANTHROPIC_API_KEY` in that header. Keep the double quotes, because single quotes stop the shell from running the gcloud command.
6. **Headers.** Check that the version reads `2026-10-21` and the beta value reads `managed-agents-2026-04-01`.